**I forward an MCP server's tool schema with `strict: true` and get a 400. Whose bug is it?**
*I didn't write that schema, I only pass it along.*

The schema probably contains a keyword outside JSON Schema. Strict tool use (`strict: true` on a tool) shares the schema rules of Claude structured outputs, and most nonstandard keywords, such as OpenAPI's `nullable` or a custom `x-order`, return a 400 error that names the offender.

Nothing cleans these up on that path. Strict tools keep such keywords, and so do raw schemas that you send directly, so removing them is your job. Read the keyword from the error, delete it from the server's schema before sending, and retry. Some rules and limits differ on Claude 5.5 and earlier models.